Setting up Databricks in Claude produces several connectors instead of one, since the Functions Server, AI Search Server and Genie Agent Server are each added on their own. To keep them distinguishable, the organization owner should consider a unique name for each. Possible choices are "Databricks UC" for the Unity Catalog functions server, "Databricks Search" for semantic search, and "Databricks Genie Agent" for natural language to SQL.